A sales operations analyst is pulling themes out of customer calls with Claude Cowork. The themes look right, but her reps log their call notes in Salesforce, and she has been copying them out by hand to work out which account raised which complaint.

A connector, which lets Cowork work directly with an outside system, removes that copying. She opens Customize → Connectors in Cowork and connects Salesforce. With that connector in place, Cowork can read the call notes logged to an opportunity, so the call themes tie back to accounts. Google Drive is offered as a connector too and is set up in the same place. She stays in control of permissions and access for the systems that she connects.